Twelve output tokens show up in a raw Claude API stream as `"usage":{"output_tokens":12}`. An application that logs how much each streamed reply consumed needs to know which Server-Sent Event (SSE) holds that object. It is the event that follows the content blocks and carries message-level updates, and there the usage object sits next to `delta`, not inside it. The event is named `message_delta`:

```
event: message_delta
data: {"type":"message_delta","delta":{"stop_reason":"end_turn"},"usage":{"output_tokens":12}}
```